**What do I get if I never mention `async_tools`?**

*New to Claude Managed Agents. My create call has only an agent and an environment. Is the agent running tools in the background, or waiting? And if I want to be explicit about "off", is null OK?*

It waits. A session created without the `async_tools` field behaves as if you had sent `{"type": "disabled"}`, and in that mode the agent does nothing else until its tool calls have results. Async tools exist only on sessions created with them.

For an explicit "off", send the disabled value. In Python:

```python
session = client.beta.sessions.create(
    agent=AGENT_ID,
    environment_id=ENVIRONMENT_ID,
    async_tools={"type": "disabled"},
)
```

Avoid `null`. The API does not read it as "disabled" and rejects the request with a 400. Either omit the field or send `{"type": "disabled"}`.